`SetEvent` is the controller method that registers an event listener in the Zoom Windows Meeting SDK. The Zoom plugin's architecture guide, in Anthropic's knowledge-work-plugins repository, places it in step 3 of its 3-step pattern: call `controller->SetEvent(listener)`, then use the controller's methods. In its audio example, `audioCtrl` is an `IMeetingAudioController*` and `MyAudioListener` is a class derived from `IMeetingAudioCtrlEvent`:

```cpp
audioCtrl->SetEvent(new MyAudioListener());
audioCtrl->MuteAudio(userId, true);  // Use feature
```